What can Claude see in Slack, and what can't it see? Anthropic takes up that question for Claude Tag (@Claude in Slack) with a deep dive into permissions and the agent-identity model. The same on-demand session presents the everyday channels and workflows of Anthropic's own engineering, data science, and GTM teams. Both topics belong to the webinar named "How Anthropic works with Claude Tag in Slack".